Client ID Metadata Documents, in which an HTTPS URL serving JSON metadata acts as the `client_id`, leave access policy fully in the server's hands under SEP-991, the Model Context Protocol (MCP) proposal created 2025-07-07. An open server can accept any HTTPS `client_id` for maximum interoperability. A protected server can restrict access to trusted domains or to specific clients. The proposal notes that server developers commonly want to limit usage to a set of clients they trust.